A commercial customer of Anthropic who wants to read about covered models will find two separate articles in the Claude Help Center. One is called simply "Covered Models", and the second is "Covered Models under a Business Associate Agreement (BAA)". Both sit in the "Privacy and legal" collection, which also has an article on Business Associate Agreements for commercial customers.